# Scenario: an inbox widget from Claude shows more than expected

Marcus asked Claude in a chat to build a widget that displays text from an email app he had connected. Custom widgets like this are a beta feature of Claude for iOS on the Pro, Max, and Ultra plans. One morning a message preview in the widget includes a card number.

He had assumed that couldn't happen. Claude is in fact told to keep passwords and bank, card, or government ID numbers out of widgets, but text supplied by a connected app can still show one.

His next concern is the locked phone. Claude attempts to mark messages, money, health, and similar values as private, though some can be missed. The marking alone hides nothing. iOS conceals those values on a locked device only when Lock Screen Widgets is turned off, so Marcus opens Settings > Face ID & Passcode and turns it off there. A value that Claude missed is not covered by that marking.

If he wants to report the widget, he has two ways in. He can tap it on the Home Screen outside its buttons, or open it in Artifacts in the Claude app. From either place he taps "···" and chooses "Report content."

Marcus then decides to get the widget out of sight. He touches and holds it, taps "Remove Widget," and confirms with "Remove." That clears it from the Home Screen only. The widget has not been deleted, and if it had a scheduled task (a job Claude sets up to supply content such as a morning digest), removal may not have stopped that task.